**Q: We already have an Admin API key for our organization. That should work for the Claude API's federation issuer and rule endpoints too, right?**

No. Admin API keys are not accepted on any Federation endpoint in the Claude API's beta organization reference. Every endpoint under `/v1/organizations/federation_issuers` and `/v1/organizations/federation_rules` requires an OAuth access token that carries the `org:admin` scope.

The requirement has no exception for read-only calls. Listing issuers or fetching one rule needs the same token as creating, updating or archiving them, and so do the endpoints that add, list and remove a rule's workspaces. You can get a suitable token from `ant auth login --scope org:admin` or from a workload identity federation (WIF) rule.